**`uvx` and `pip` for Python MCP reference servers**

`uvx` and `pip` are the two ways to run Python-based Model Context Protocol (MCP) reference servers, and `uvx` is the recommended one. For the Git server:

```bash
# Using uvx
uvx mcp-server-git@2026.11.27

# Using pip
pip install mcp-server-git==2026.11.27
python -m mcp_server_git
```

Both forms pin an exact version: `uvx` uses `@` and `pip` uses `==`. Check the package's PyPI page for the current version and update the pin when a security fix is released. Dependencies of the package are not covered by the pin.